When the only admin of a Claude Console organization is leaving, the replacement has to be made an admin before the departing person is removed or given another role. An Admin API request that would leave the organization with no admin fails with a 400. A script can recognize this case by reading `error.details.error_code`, which is set to `cannot_remove_last_rbac_role`.